The `token_endpoint_auth` union belongs to the `refresh` block of an `mcp_oauth` credential, the kind of Claude Managed Agents (beta) vault credential that stores OAuth tokens for an MCP server. Its `type` field picks one of three shapes, and only the first has no `client_secret`:

```json
{ "type": "none" }
{ "type": "client_secret_basic", "client_secret": "..." }
{ "type": "client_secret_post", "client_secret": "..." }
```

Choose `"none"` for a public OAuth client, one that has no secret. The other two values are for confidential clients and carry the secret alongside the `type`.